**Q: The TypeScript compiler is complaining about `event_deltas` and `injection_location` in the road trip planner quickstart. My guess is that my Anthropic SDK is too old. Is that right?**

Yes. The debugging guide for the road trip planner, a Claude Managed Agents quickstart in anthropics/claude-quickstarts, lists this symptom. When `tsc` rejects `event_deltas`, `injection_location`, or the `lib/sessions/accumulate` import, the installed `@anthropic-ai/sdk` predates the 2026-07-01 Managed Agents update. The app depends on these features: `event_deltas` requests live previews on a session's event stream, and `injection_location` on a vault credential says where in a request the key goes (a header for the National Park Service, the JSON body for Windy). Upgrading `@anthropic-ai/sdk` is the fix.